The cram-mode schedule of the study-plan skill in Anthropic's claude-for-legal Law Student plugin, meant for exams less than 4 weeks away, has MBE blocks every day, essay practice every other day and one simulated exam per week. Over the last 2-3 days it calls for sleep and a taper, and no hard drilling is scheduled for the day before the exam. The skill's reason is that students who cram through the night before score worse.